Sofia buys advertising for an online language school across several platforms. The sign-up counts reported by each platform disagree, and she wants to see how each platform's tracking is set up on the site and what makes it fire.

The `gtm-conversion-tags-check` skill addresses that part of her problem. It ships in PaidSync's Claude marketplace plugin, Google Tag Manager Skills by PaidSync.ai, and it checks every conversion tag in a Google Tag Manager container. Its coverage includes Google Ads conversion and Conversion Linker, GA4 events, and event tags for Meta, LinkedIn, TikTok and Microsoft UET. For each tag, it also looks at the trigger that the tag fires on.

With the triggers covered tag by tag, Sofia can compare what sets off her Meta tag with what sets off her Google Ads conversion tag. The plugin works from a container export or live through the bundled PaidSync connector.